**Could a citation point past the end of my document?**

*Paranoid backend engineer here. Can the Claude API hand me a citation for page 40 of a 12-page PDF, or for a document I never sent?*

Not with the citations feature. Citations are guaranteed to contain valid pointers to the documents you provided.

The guarantee comes from how they are produced. The API itself parses citations into defined response formats: page ranges for PDFs, character ranges for plain text, and content block ranges for custom content documents. It also extracts `cited_text`, the quoted passage, directly. This applies when your documents have `citations.enabled=true`. Quotes that you request through prompting alone do not go through this parsing, which is why the feature offers better citation reliability than prompt-based approaches.